**v2.1.225 and the runner's base directory check**

v2.1.225 is the dividing line for how a Claude Code self-hosted runner treats an unwritable `--base-dir`. Before that version, the runner didn't check the base directory at startup, so the misconfiguration failed sessions after the runner had picked them up. From v2.1.225 on, the runner exits at startup with `cannot create or write to base directory`. Self-hosted environments run cloud sessions on runners inside your network and are in public beta on Team and Enterprise plans.